**How to choose a Claude Code version for AGENTS.md and on-demand instruction files**

Several memory behaviors in Claude Code depend on the version. Print yours first:

```bash
claude --version
```

Then compare it with these milestones.

* **v2.1.277** is the minimum for loading `AGENTS.md`, a repository's project-instructions file that Claude can read in place of `CLAUDE.md`.
* **v2.1.280** is the first version in which a directly read `AGENTS.md` can be confirmed by finding its path in `/memory`. Before it, `/memory` and `/context` omitted the file, so asking Claude what its project instructions say is the way to check.
* **v2.1.281** matters for certain sessions. Before it, some sessions, including those on Amazon Bedrock or with telemetry disabled, couldn't load `AGENTS.md`. Update to v2.1.281 or later if that describes yours.
* **v2.1.309** concerns files that load on demand, such as a subdirectory `CLAUDE.md` or a path-scoped rule. Earlier versions didn't apply the per-file size limit to them. Where it applies, Claude receives only the start of an oversized file and a note to read the rest with the Read tool.

If your session can't load `AGENTS.md`, place a `CLAUDE.md` next to it that imports it with an `@path` reference:

```markdown
@AGENTS.md
```

The same file solves a different problem: keeping an existing `CLAUDE.md` while still giving Claude the contents of `AGENTS.md`.